**Q: Our MCP working group has a dispute, and the other side works at the same company as one of the Core Maintainers. Could that Core Maintainer end up as the judge?**

No. In the Model Context Protocol (MCP) project, the Core Maintainer designated to resolve a dispute inside a working group or interest group must share no organizational affiliation with the parties. That excludes a Core Maintainer from the other side's organization, and equally one from yours.

How the dispute reaches a Core Maintainer depends on its kind. A technical disagreement normally goes first to the WG Lead (working group lead) or IG Facilitator (interest group facilitator), but the project's rules for working and interest groups list certain disputes that go straight to Core Maintainers.